**Why template log queries come back empty**

Asking the email-agent demo (anthropics/claude-agent-sdk-demos, Actions Specification v2) for the execution history of one action template yields `[]` even after that template has run and its entries sit in the JSONL log files. The lookup is unimplemented. Making it work means reading those files and keeping the lines whose `templateId` matches, following the approach of `ListenersManager.getListenerLogs()`. The placeholder is the TypeScript method `ActionsManager.getTemplateLogs`, which takes a `templateId` and a `limit` that defaults to 50.